**What `oidc token` and `token holds no role` tell an operator**

`oidc token` is the text to search for in a self-hosted Claude Managed Agents server's log after a single sign-on request returns `401`. The token failed a check, and the same line states the reason. `token holds no role` goes with a `403`. It means that none of the groups in the token matches an item in `roles`, the issuer entry's list that maps identity provider groups to `admin`, `developer`, or `user`.